**I'm designing a job that keeps a Claude Tag Bundle's plugins in line with a list in our repo. What sequence of calls should it make?**

Read, merge, update. Call Get Bundle Plugins for the current list, merge the plugins added since your last request into your copy, and send the result as `plugin_ids` to Update Bundle Plugins. Skipping the read is risky because the update removes whatever you leave out, and removed plugins can't always be restored.

Your copy can go stale without any API call. People can edit the list in claude.ai, and read-only mode doesn't stop them. Also, when someone connects a credential, claude.ai adds Anthropic's plugin for that service in the case of some services. The Claude Tag API is a beta for Claude Enterprise organizations.